An orchestra's developer runs two MCP servers behind an MCP tunnel in Claude Enterprise: a score library that musicians already use, and a new rehearsal-room scheduler. She has edited the authorization server's metadata and each MCP server's `/.well-known/oauth-protected-resource`, and wonders whether an Owner must now rebuild everything.

Her edits are split metadata, in which the documents list one hostname for browsers and a tunnel hostname for Claude. The last step depends on each server's connector. The score library's connector was added without **Tunnel OAuth configuration**, so it needs only a 5-minute wait, after which Claude reads the metadata again at the next sign-in. Connected members might need to connect again. The scheduler has no connector yet, so she asks an Owner to add one with **Tunnel OAuth configuration** off. A connector that had the setting on would have to be removed and added again.